After years of writing README files, a technical writer pastes a neatly formatted update into his team's chat and finds that the heading, the bold words and the links don't come out as he intended. The cause is that Slack uses its own markup syntax, called mrkdwn, which differs from standard Markdown. The slack-messaging skill in the partner-built Slack plugin (anthropics/knowledge-work-plugins) tells Claude: "Always use mrkdwn when composing Slack messages".

The differences behind his trouble are listed among the skill's common mistakes:

```
Markdown        mrkdwn
**bold**        *bold*
[text](url)     <url|text>
## headers      *bold text* on its own line
```

Slack also does not render `---` as a horizontal rule. Some forms look familiar, such as backticks for code, `> text` for a quote and `1. item` for a numbered list.